**Debugging checklist for an impossible zero**

Every row of a Claude app's eval shows `cost_usd` as `$0.00`, although real calls were made. Three questions narrow it down. Does the script read a field under a different name than the data uses? Did a lookup come back empty without complaint? Did an exception get swallowed and replaced by a default? Until the cause is found, the table stays unshared, because it describes faulty plumbing and not the application. The correct label for a zero of this kind is a runner bug.